Getting from a schedule to the session that it launched takes one lookup in Claude Managed Agents: the `session_id` comes from fetching the deployment run, and the session events then show the work in progress. The cue for that lookup is the webhook confirming that the scheduled run created its session, `deployment_run.succeeded`. It can be matched to the run's `deployment_run.started` event because both carry an identical `data.deployment_run_id`.